**Is an MCP server locked into one JSON Schema version, or can a schema say which version it's written in?**

A schema can say so. SEP-1613, the Model Context Protocol (MCP) proposal created on 2025-10-06, set JSON Schema 2020-12 as the default dialect (version) and also stated that an embedded schema MAY include an explicit `$schema` field to declare a different one. Its example shows the form of an explicit declaration, in this case naming 2020-12 itself:

```json
{
  "$schema": "https://json-schema.org/draft/2020-12/schema",
  "type": "object",
  "properties": {
    "name": { "type": "string" }
  }
}
```

To use another dialect, put that dialect's identifier in `$schema`. Clients were only required to support at least 2020-12. Since SEP-1613 is a historical record, confirm present rules in the current MCP specification.